**Our maintenance system logs a stop at 06:10 and the ERP shows the same stop at 07:10. I'm fairly new here, but one of them must be wrong, surely?**

Not necessarily. The shared file `absent-is-not-zero.md` in Anthropic's Claude for Manufacturing plugin points out that different systems record time differently. Some store local plant time, some store UTC, and some are naive, meaning the timestamp carries no time zone at all. Because of that, two systems can describe the same event an hour apart, and neither one is wrong about its own clock. In a case like yours, the 06:10 and the 07:10 could both be accurate readings under different conventions. The file treats this as the starting point for its rules on cross-system timestamp alignment.